Developers do not always have to wait for something to join the standard Claude API before trying it. Early access covers both features that are still experimental and model capabilities that are new. The way to get that access on Claude Platform is a beta header. For instance, outcomes in Claude Managed Agents (sessions that iterate toward a defined result) are in beta on every model, and the beta header that opens them is `managed-agents-2026-04-01`.